**How to add a breakout to the Claude Agent SDK workshop repo**

The anthropics/agent-sdk-workshop repo holds hands-on materials for the Claude Agent SDK in Python. A breakout is an exercise in which attendees assemble an agent from pre-built tools and sub-agents without writing code. A maintainer adds one in six steps, in this order.

1. **Copy the template.** Copy the directory `extend/_template/` to `02-breakouts/your-name/`, replacing `your-name` with the name of the breakout.

   ```bash
   cp -r extend/_template/ 02-breakouts/your-name/
   ```

2. **Write the mock data.** Tools in the workshop are backed by static JSON. The data for the new breakout must be JSON that matches the shapes described in `freeform/data/README.md`.

3. **Fill in `config.py`.** Give three settings their starting values: `TOOL_CATEGORIES`, `SUBAGENTS` and `SYSTEM_PROMPT`.

4. **Design an edge case.** An edge case here means a scenario where the obvious move is wrong. In the existing account-intelligence breakout, for example, account A-2201 looks healthy on usage metrics, but its executive sponsor has just left. A lazy prompt calls it an easy renewal, while a thorough prompt recommends finding a new champion first.

5. **Write the README.** It covers the scenario, test prompts and "what to tinker with".

6. **List the breakout.** Add it to the table in `02-breakouts/README.md`.

All breakouts have the same shape (`config.py`, `run.py`, `README.md` and `data/`) and use the same `_shared/` runner, so a facilitator who has learned one can run any room.